**Plugin rows in `/plugins` in the Claude Code VS Code extension**

`/plugins` in the Claude Code VS Code extension gives each plugin a row from which it can be configured or uninstalled. The controls follow the **New Look** design setting, `claudeCode.newLook`:

| Task | New Look on | New Look off |
| :- | :- | :- |
| Configure a plugin | **More actions > Configure options** | Gear icon |
| Uninstall a plugin | **More actions > Uninstall** | Trash icon |